Between 10 and 15 inclusion criteria, each detailed and giving specific values, and between 15 and 30 detailed exclusion criteria spanning all categories are what a drafted protocol foundation is checked for. Its Schedule of Activities table is expected to have 20 to 30 rows and 12 to 20 columns. These ranges come from the pre-finalization quality checklist of Step 2 in the clinical-trial-protocol skill, published in the anthropics/healthcare repository.